**It's my hardware, so I assume securing a self-hosted Claude agent sandbox is 100% my problem. Correct?**

Not quite. The security model for self-hosted sandbox environments in Claude Managed Agents (beta) is a shared responsibility model, so responsibility does not sit entirely with you or entirely with Anthropic.

The architecture is split as well. Tool execution, files and network egress stay in infrastructure you control, where your worker process runs each tool call. Anthropic keeps running the agent: Claude operates on Anthropic's side, receives tool inputs and outputs there, and Anthropic stores the skills and memory stores that your sandbox copies for a session. Treat the deployment as one with two responsible parties when you plan its security.